`fallback_message`, an entry type in `usage.iterations`, proves that a fallback model ran and nothing more. Server-side fallback, the Claude API beta that retries refusals on another model, produces the same iteration pattern whether the last model answers or refuses: a `message` entry for each model that declined, followed by `fallback_message`. When every model declined, `content` carries one `fallback` block for each handover and `stop_reason` is `refusal`. Checking `stop_reason` is what separates a rescued request from one that all models turned down.